**Q: A teammate uses a Claude Code slash command that never shows up in my menu. What happens if I just type it out and submit it anyway?**

If the command isn't available to you, submitting it won't run it. Claude Code responds with either "Unknown command" or a message explaining why the command is unavailable. Its absence from your menu fits the same cause, since Claude Code omits most unavailable commands from the `/` list.

Availability can depend on things like plan, version, or sign-in. For example, `/teleport` requires a claude.ai subscription, and `/voice` requires a Claude.ai account.

There is one other possibility. A few available commands, such as `/heapdump`, are hidden by design, and those do run when you submit the full name.